# Decision guide: Claude Design, Claude Slides, and output formats

Start from the thing you need to end up with.

| You need | Use | What happens |
|---|---|---|
| A mockup people can interact with | Claude Design | You describe the UI and get a working interactive prototype. |
| A landing page or microsite | Claude Design | Claude builds a polished single-page site. |
| Revisions to a design | Claude Design | You leave inline comments on the canvas and ask Claude to implement them. |
| A presentation | Claude Slides | Claude makes an on-brand deck from notes, reports, or an existing conversation. |

**Is your plan covered?** Claude Design, which creates on-brand designs, prototypes, and interactive microsites through conversation with Claude, is available on Free, Pro, Max, Ultra, Team, and Enterprise. On Team and Enterprise it starts out turned on. Claude Slides is now the dedicated tool for presentations, and organizations control it through its own setting in Organization settings > Artifacts.

**Where does the finished work go?**

- For a file, Claude Design exports to HTML, PDF, PNG, and ZIP.
- For engineering, hand the design off to Claude Code, or export the design intent for the development workflow your team already uses.
- For further work in another product, Claude Design can send designs to partner tools.
- For a deck, Claude Slides exports to PowerPoint or PDF.

PDF appears in both export lists, so the format alone won't tell you which tool to open. A request for a PowerPoint deck points to Claude Slides, while a request for an interactive prototype or a single-page site points to Claude Design.